When a Compliance API response on Claude Platform quotes your own version string back and calls it invalid, the server received an API version it does not offer, or an empty one. All endpoints react the same way, with status 400 and type `invalid_request_error`. For a request that carried `2026-10`, the message reads `anthropic-version: "2026-10" is not a valid version`. The quoted text shows exactly what arrived, and the value to correct is that of the `anthropic-version` header.